If Claude Code on Windows fails to save a file that Claude is editing, check which other programs have that file open and close them. Once nothing else holds the file, tell Claude to repeat the edit. This is the fix for the error that begins with the code `EBUSY`, shown in full as `EBUSY: Windows couldn't save the file`.